**`asyncio.to_thread` with the Managed Agents session tool runner**

`asyncio.to_thread` is the route for blocking work when a Python app uses the async session tool runner (`client.beta.sessions.events.tool_runner`) for Claude Managed Agents. Two kinds of code must not block: the approval function you write to decide paused tool calls, and any async tool given to the runner. Below, `run_suite` stands for your own blocking function.

```python
import asyncio
from anthropic import beta_async_tool

@beta_async_tool
async def run_tests(test_path: str) -> str:
    return await asyncio.to_thread(run_suite, test_path)
```